To make sure a call to a given browser operation never reaches your driver code, let the SDK block it. The beta browser toolset in Anthropic's Python and TypeScript SDKs rejects Claude's call ahead of the driver (your browser-controlling class) whenever the operation, called a member, is off. Disabling that member in `configs` produces this behavior.